**Q: I assume the safest way to prompt Claude Fable 5 in Claude Cowork is a thorough list of rules. Is that right?**

Anthropic advises otherwise. Its article "Working with Claude Fable 5 in Claude Cowork" (July 16, 2026), written by Josefina Albert of Anthropic's Education team, recommends briefing the model as you would a colleague: say who the work is for, when it is needed and what it has to accomplish.

Constraints still have a place, and "keep it under two pages and use plain language" is a fine instruction. Their limit is that a constraint only tells Claude what not to do. Context tells Claude what the work is for, which lets it make the right call in situations your constraints didn't anticipate.